The build for a comic publisher's lettering tool fails on the line that passes a speech bubble's text to the assistant. The developer first assigned the sentence straight to the message body, then tried wrapping it in `anthropic.String`, and neither matches the expected type.

For a Claude Managed Agents user message in the Anthropic Go SDK (`Beta` namespace), the `Content` field of `anthropic.BetaManagedAgentsUserMessageEventParams` is a slice. Its elements are `anthropic.BetaManagedAgentsUserMessageEventParamsContentUnion` values. A union here is a struct in which the caller sets the variant it needs. Text uses the `OfText` variant, a pointer to `anthropic.BetaManagedAgentsTextBlockParam`, and that struct's `Text` field is a plain string with no wrapper:

```go
message := &anthropic.BetaManagedAgentsUserMessageEventParams{
    Content: []anthropic.BetaManagedAgentsUserMessageEventParamsContentUnion{{
        OfText: &anthropic.BetaManagedAgentsTextBlockParam{
            Text: "Shorten this bubble to eight words",
        },
    }},
}
```

The `message` pointer then fills `OfUserMessage` in an event passed to `client.Beta.Sessions.Events.Send` along with the session ID.